Budget for a saving of up to 30% on most work, not the 87% per solved task that Anthropic recorded on its SWE-bench Pro subset. That benchmark result came at default effort with about 10 more points of score, and it was still 85% when priced at the older model's rates. The upgrade in question is Claude Sonnet 5 to Claude Sonnet 5.5. The preceding step, from Claude Sonnet 4.6 to Claude Sonnet 5, gained 5 points on the same subset for 16% less per solved task.